**Getting a version ID, most recent change first**

Before a past snapshot of an agent's memory can be inspected or redacted, its version ID has to be found. In Claude Managed Agents memory stores, which are in beta, each change to a memory leaves an immutable version, and the history comes back with the latest change at the top. The Python method that produces this history is `memory_versions.list`. Supplying `memory_id` restricts the output to one memory, and each item exposes `id` and `operation`.

```python
versions = client.beta.memory_stores.memory_versions.list(
    store.id,
    memory_id=mem.id,
)
version_id = versions.data[1].id
```

Index `1` selects the second entry in the newest-first list.